`authToken` is the client option that carries the environment key when the TypeScript SDK runs an always-on worker for a self-hosted Claude Managed Agents environment. The client built with it is passed to `EnvironmentWorker`, which also receives the key as `environmentKey`, next to `environmentId`, `workdir` and `signal`.

```typescript
import Anthropic from "@anthropic-ai/sdk";
import { EnvironmentWorker } from "@anthropic-ai/sdk/helpers/beta/environments";

const environmentKey = process.env.ANTHROPIC_ENVIRONMENT_KEY!;
const environmentId = process.env.ANTHROPIC_ENVIRONMENT_ID!;
const client = new Anthropic({ authToken: environmentKey });
const ctrl = new AbortController();

await new EnvironmentWorker({
  client,
  environmentId,
  environmentKey,
  workdir: "/workspace",
  signal: ctrl.signal
}).run();
```